Anyone who wants to sign off on every event Claude adds or deletes should review the settings ahead of the request, because some of them let Claude act without asking. The settings that matter are the message box's **Permission mode** where it's present, **Tool permissions** for the connector, and each scheduled task's own approval mode. Reading works differently: by default, Claude doesn't ask before reading a calendar linked through the Google Calendar connector.